**Seven platforms with a stable bash tool**

The bash tool (`bash_20250124`), Claude's way of requesting shell commands that an application then runs, has stable status on seven platforms:

- Claude API
- Amazon Bedrock
- Amazon Bedrock (bedrock-runtime)
- Claude Platform on AWS
- Claude Models on Google Cloud (Anthropic managed)
- Claude Models on Google Cloud (Google managed)
- Microsoft Foundry